`thresholds.md` is a reference file in the business-pulse skill of Anthropic's Small Business plugin, kept in the GitHub repository anthropics/knowledge-work-plugins at `small-business/skills/business-pulse/reference/thresholds.md`. It sets red, yellow and green cutoffs for each section of the pulse, the status report the skill produces. The values are defaults for small and medium businesses (SMBs), and they are meant to be edited so that they match the owner's actual targets and plan.